**Q: Before we commit: is Claude's programmatic tool calling still a beta, and is it limited to the first-party API?**

It is a stable feature, and it's offered on four platforms, with stable status on each:

- Claude API
- Claude Platform on AWS
- Claude Models on Google Cloud (Anthropic managed)
- Microsoft Foundry (hosted on Anthropic)

The qualifiers in parentheses matter, since they name the specific Google Cloud and Foundry offerings that are covered. Programmatic tool calling lets Claude write code that calls your tools inside a code execution container instead of returning to the model for each call. It requires the code execution tool at version `code_execution_20260120` or later, along with a supported model such as `claude-opus-5-6`.